Rapid back-to-back messages from an MCP App can be refused by Claude, and so can messages that follow shortly after the user has declined one. An automatic retry loop is therefore the wrong response when a send doesn't go through. The right design keeps the sending control active, for example a shopping list app's dinner-planning button, and lets the user try again. A new call to `app.sendMessage` then comes from the user's action and never from retry logic.